Money for a Claude Managed Agents (beta) budget is described by a number of cents, written as a string, together with a currency. A $5 cap in US dollars is therefore the string "500" plus `BetaCurrency::Usd`. Rust code joins those two pieces through `BetaMonetaryAmount::builder()`, from `anthropic::types::beta` in the Anthropic Rust SDK, and ends the chain with `.build()`.

```rust
let cap = BetaMonetaryAmount::builder()
    .amount("500")
    .currency(BetaCurrency::Usd)
    .build();
```